Missing entries in a Claude API listing, seen from Rust, can come from reading only the first page. In Anthropic's beta `anthropic` crate, an awaited `list()` call stops at one page. To cover every page without fetching them by hand, drop the `.await` from the call, write `.auto_pager()` there, and consume the results in a loop around `try_next().await?`.